**Q: My Claude Code plugin command hands a review off to an agent. I figure naming the agent is all the command should contain, since the agent is defined elsewhere. Correct?**

Not according to the command-development skill of the plugin-dev plugin (anthropics/claude-plugins-official). It advises that a slash command launching a plugin agent should also document the agent's capabilities and reference the plugin resources the agent uses. Its "Deep code review" example names the code-reviewer agent and then continues:

```markdown
The agent will analyze:

- Code structure
- Security issues
- Performance
- Best practices

Agent uses plugin resources:

- ${CLAUDE_PLUGIN_ROOT}/config/rules.json
- ${CLAUDE_PLUGIN_ROOT}/checklists/review.md
```

The first list documents what the agent does, and the second points to its resources. `${CLAUDE_PLUGIN_ROOT}` is an environment variable that resolves to the plugin's absolute path.